Dmitri runs the website for a chess club that holds paid video lessons. Members keep noticing the entry code and invitation link inside the embedded call, and he would prefer that these not get passed around.

Hiding the passcode, meeting info or invite URL is a common Zoom Meeting SDK request, according to the Zoom plugin in Anthropic's knowledge-work-plugins repository. Its reference "Forum-Derived Top Questions (Meeting SDK)" says to separate what official SDK flags and APIs support from what they don't. When the goal is not leaking the passcode, the most reliable approach is usually to use meeting settings that reduce exposure, avoid displaying the passcode in one's own UI, and not log it client-side. Where the developer controls the invite surface, as in Component View (the npm integration using `ZoomMtgEmbedded`), the invite UI shouldn't be rendered.